Ravi, an on-call site reliability engineer, gets paged by a check he wrote himself. A colleague's temporary cap increase shows an end time that has already passed, yet the higher cap is still in place.

His check assumes too much. In the `anthropic_effective_spend_limits` data source of the public-beta Anthropic Terraform provider, `items.auto_raise.expires_at` is an RFC 3339 datetime marking when an automatic raise expires, which is the start of the limit's next period. The limit does not drop back at that instant. It keeps the raised amount until Anthropic reverts it some time later, so `expires_at` can be in the past while the raise is still reflected.

Ravi changes the check so that a past `expires_at` alone no longer pages him.